**`allowedEgressHosts` and web search**

`allowedEgressHosts` is the egress allowlist in Claude Desktop on third-party (3P), and it does not limit web search. That holds whether the inference provider runs the search or the built-in `websearch` server does. The allowlist matters at the next step, when the agent tries to fetch a page that a search turned up. To permit those fetches, add the pages' hosts to `allowedEgressHosts`, or open public pages to Web Fetch, the tool that retrieves a specific URL.